**Rate sheet: 1-hour prompt cache writes by Claude model**

A prompt cache entry holds a processed prompt prefix for reuse. It lasts 5 minutes by default, and every use of the cached content refreshes it at no extra charge. Where 5 minutes falls short, a 1-hour duration can be bought at these write prices per million tokens (MTok):

| 1-hour write | Claude models |
|---|---|
| $20 | Fable 5.1, Mythos 5.1, Fable 5, Mythos 5 |
| $16 | Fable 5.2, Mythos 5.2 |
| $10 | Opus 5, Opus 4.8, Opus 4.7, Opus 4.6, Opus 4.5 |
| $8 | Opus 5.6, Opus 5.5 |
| $6 | Sonnet 4.6 |
| $4 | Sonnet 5.6, Sonnet 5.5, Sonnet 5 |
| $2 | Haiku 4.5 |
| $1 | Haiku 5.5, prompts over 100,000 tokens |
| $0.20 | Haiku 5.5, prompts up to 100,000 tokens |

*Note A.* Mythos 5.2, Mythos 5.1 and Mythos 5 have limited availability.

*Note B.* The fivefold step on Claude Haiku 5.5 applies to its other prices too. Crossing 100,000 tokens raises base input from $0.10 to $0.50, 5-minute writes from $0.125 to $0.625, cache hits from $0.01 to $0.05 and output from $0.50 to $2.50. Cache reads and writes count toward the prompt length.

*Note C.* When judging whether 5 minutes is enough, measure the gap between request starts. The lifetime runs from the start of the request that writes or reads the entry, so generation time is deducted from it. A response that streams for 4 minutes leaves about 1 minute for a follow-up request with the same prefix to begin.